**Self-Test: Diagnosing a Hill-Climb That Has Stopped Climbing**

Each item describes an invented situation in `/claude-api hillclimb`, the loop that improves a Claude-powered app against a fixed eval by editing an artifact (the content being tuned) once per round.

**1.** One language in the eval trails the others whichever feature a round targets. What is the likely cause?

*Answer:* The artifact's structure. A single dimension, such as a language or a provider, that lags regardless of the target is a structural tell. Candidates for the fix are merging duplicated facts into one table, splitting a monolith file and correcting the routing.

**2.** The same review finding has appeared in several rounds. Should it get another paragraph of content?

*Answer:* No. A recurring finding is also structural, so reorganize.

**3.** The latest round gained two cases. Two runs of unchanged code differ on two cases as well. Is the gain real?

*Answer:* It can't be told apart from variance. When pass/fail flips between identical-code runs match the round-over-round delta in size, this lever is at the noise floor. Report the best result so far, and offer more reps (repeated runs) or another target.

**4.** After a grader fix and re-grade, the former best variant is still first, but its margin over the baseline has shrunk to noise. Continue?

*Answer:* No. Continuing needs the same winner and a lead that held. Here the earlier rounds optimized the wrong signal, so present the before/after grades and propose starting again from baseline.

**5.** Three rounds of reasonable edits left the test score inside the noise band. What should round four be?

*Answer:* A categorization round that sorts the remaining failures by root cause.